A chat product that retries Claude refusals on a second model may want the retry to go through whether or not the discount does. Sending the refusal's token as a bare string doesn't give that, since a failing token then produces a 400 error. Send this object as `fallback_credit_token` instead:

```python
{"token": token, "mode": "best_effort"}
```

When the token fails, the retry is answered anyway and billed at the normal price. This is the `best_effort` redemption mode of fallback credit, in beta on the Messages API.